An app streaming media from a Zoom webinar cannot count on a full stream for everyone present. Full streams belong to panelists, while attendees may not have them, as the partner-built Zoom plugin for Claude states in its table of product differences. The other two products list "All participants": Meetings and Video SDK sessions. The limit therefore applies only to the webinar form of Zoom RTMS.